Claude.ai is the tool used in the examples of AI Fluency for Builders, a Claude Academy course for product people, engineers and makers. The course recommends that learners have access to an AI tool so that they can practice hands-on. That tool does not have to be Claude.ai, since any AI assistant will work.